**Q: To keep things simple I'd like one constant with every agent-related beta name in it, sent on all my Claude API calls. Extra names are harmless, right?**

They aren't always harmless. Endpoint-specific beta headers, the ones that a beta API requires on each request, can't always be combined. Memory stores are the case that will break your constant. On `/v1/memory_stores`, `agent-memory-2026-07-22` takes the place of the Claude Managed Agents value `managed-agents-2026-04-01`, so a request with this header is rejected with a `400` error:

```http
anthropic-beta: managed-agents-2026-04-01,agent-memory-2026-07-22
```

For the Claude API's memory store endpoints, drop the Managed Agents name:

```http
anthropic-beta: agent-memory-2026-07-22
```

Choose the value per endpoint in your raw HTTP code. If you call through the Claude SDK instead, the conflict doesn't arise, because the SDK picks the correct header for each endpoint.